Starting a review from the end of a cloud session's conversation is a job for the server, not for a client-side sort. The `created_at` values in a Compliance API remote session transcript are commit timestamps: two messages in a row may have the same value or appear slightly out of sequence, and sorting on them can jumble the exchange. Claude Enterprise organizations calling the remote session messages endpoint get oldest-first results by default and should preserve whatever order comes back. To flip the direction, add `order=desc` to the request.